Scattered `print` statements are the only record of what a Python Discord bot for a board-game club sends to Claude. Its maintainer wants a proper entry per request, visible in the terminal first.

The Anthropic Python SDK can emit an OpenTelemetry span, a record of one operation, for each request. Upgrade the SDK, and add the OpenTelemetry SDK only if the application doesn't use it yet:

```bash
pip install --upgrade anthropic
pip install opentelemetry-sdk
```

The bot has no OpenTelemetry code, so it needs both. Next, the maintainer registers a tracer provider, the object that creates spans, before the first call to trace:

```python
from opentelemetry import trace
from opentelemetry.sdk.trace import TracerProvider
from opentelemetry.sdk.trace.export import ConsoleSpanExporter, SimpleSpanProcessor

provider = TracerProvider()
provider.add_span_processor(SimpleSpanProcessor(ConsoleSpanExporter()))
trace.set_tracer_provider(provider)
```

A `client.messages.create` call then shows one `anthropic.messages.create` span in the console.